On Monday a bike-share operator's repair dispatcher behaves in two ways at once. The dispatch runs that began on Sunday night are still working, while every new run fails to start. The only weekend change was a script that retired an "old-looking" workspace setup.

That setup was the Claude Managed Agents environment, the resource whose config says where a session's tools execute. Once an environment is archived, new sessions can't reference it, and existing sessions continue. An archived agent, the stored config with model, system prompt and tools, follows the same rule.

Archiving can't be reversed, and the archived resource stays read-only. New dispatch runs therefore have to reference an environment that isn't archived. Before archiving an agent or environment, check that no code still uses it when calling `POST /v1/sessions`, and archive only when explicitly asked.